**Zoom products that support RTMS**

RTMS, Zoom's stream interface reached over WebSocket, is listed for five products in the RTMS webhooks reference of the partner-built Zoom plugin (anthropics/knowledge-work-plugins): Zoom Meetings, Zoom Webinars, Zoom Video SDK, Zoom Contact Center and Zoom Phone. The products have different event names, and app types vary among them, but the reference states that "Once connected, the WebSocket protocol is identical across all products."